**Does my runner need to write a case-by-round table?**

It does not. During `/claude-api hillclimb`, the loop that improves a Claude-powered app against a fixed eval, either report builder (full or lite) reads the `results.jsonl` files and produces the same grid: each case's mean primary-metric score, one row per case and one column per round. Deriving it this way keeps the grid consistent with the underlying results. The output path is `trajectory/scores.tsv`.